**I'm a contractor building a Claude Tag API integration for a client. Headers look right, but nothing resolves. Could it be their account?**

It could. The Claude Tag API is in beta and is offered only to Claude Enterprise organizations. When the API isn't enabled for an organization, the symptom is a `404` from all of its endpoints, which is easy to mistake for a bad ID. Ask your client to confirm that theirs is a Claude Enterprise organization.

Before you raise it with them, rule out the other cause of an across-the-board `404`, a missing `anthropic-beta: experimental-claude-tag-2026-10-21` header. Listing workspaces with no filter is a good check: a `404` there leaves only the header or enablement as causes.